Sofia's project-planning agent used to keep a checklist that her interface displayed beside the chat. After an SDK upgrade, her sessions on Sonnet 5 no longer produce one.

The tools behind that checklist became opt-in. Version 0.3.233 of the Claude Agent SDK for TypeScript removed the todo and task-tracking tools (`TaskCreate`, `TaskGet`, `TaskUpdate`, `TaskList` and `TodoWrite`) from the default tool surface on Opus 4.8, Sonnet 5, Fable 5, Mythos 5 and newer models.

Any one of three steps keeps them:

- Name the tools in the `tools` option.
- Reference them in `allowedTools`.
- Set `CLAUDE_CODE_ENABLE_TODO_TOOLS=1`.

Sofia can add the tool names her interface depends on to `tools`, or set the variable where the agent runs:

```bash
export CLAUDE_CODE_ENABLE_TODO_TOOLS=1
```